A deputy general counsel rolling out several legal tools to his team wants to know which answers carry over between them and which must be given separately for each one.

The `cold-start-interview` skill of the `regulatory-legal` plugin in anthropics/claude-for-legal draws that line. The shared company profile, stored at `~/.claude/plugins/config/claude-for-legal/company-profile.md`, holds these answers: practice setting, company name, industry, what the company sells, size, jurisdictions, regulators, risk appetite and escalation names. The skill says these should not be re-asked if the profile exists.

Plugin-specific questions stay per-plugin. The skill's examples are playbook positions, review framework, house style and supervision model. He can tell his team that facts such as jurisdictions and escalation names are entered once for the claude-for-legal plugins, while something like house style is answered within each plugin.